Channel-only access in Claude Tag prevents a Slack channel from using Bundle credentials held at its workspace or any wider level. It is one case where a request matching both an allow entry (a Bundle rule that lets requests through) and a credential can go out without the credential. Elsewhere, such a request usually receives the matching credential, even from a wider precedence level. Since the result varies by channel, don't add allow entries for requests that a credential already matches. The Claude Tag API for these entries is beta and Claude Enterprise only.